In Claude Platform's Compliance API, the `security_posture` resource under `/v1/compliance/organizations/{organization_id}/` has a flat design. One request covers exactly one organization, and the response comes back whole, without pagination. Nothing sits beneath the resource: there is no subresource for an individual control and none for a summary. A client interested only in the `sso_enabled` control still fetches the full response and finds that entry in the `controls` array.